A company whose Model Context Protocol (MCP) server runs at an internal address such as `mcp.acme-corp.internal`, or installs only from a private package registry through a command like `npx -y @acme/mcp --registry https://artifactory.acme-corp.internal/npm`, has a private server: access is limited to a small group of users. That company is advised to run a private MCP registry of its own and list the server there, because the official MCP Registry (in preview) excludes private servers.